A help-desk technician gets a ticket from an employee who says she cannot get into Claude with her company account. Instead of asking for screenshots, he queries Anthropic's Compliance API at `GET /v1/compliance/activities`. Single sign-on (SSO) leaves `sso_login_initiated` when a user starts the flow, `sso_login_succeeded` or `sso_login_failed` for the outcome, and `sso_second_factor_magic_link` when an SSO second factor magic link is used. A successful sign-in with Google, Apple or Microsoft is `social_login_succeeded`. On the way out, `user_logged_out` means a user signed out of one or all sessions, and `session_revoked` means a user revoked a specific session.

```
GET /v1/compliance/activities?activity_types[]=sso_login_initiated&activity_types[]=sso_login_failed
```

Some sign-in, failed sign-in and sign-out activities apply to several organizations and are copied to each. A key restricted to one organization returns that organization's copies, while a key for the parent organization never returns copies.